For finding tickets in RT and reading what they contain, Claude can call `search_tickets`, `get_ticket`, `get_ticket_history`, `get_transaction` and `get_ticketsql_grammar`. Ticket searches are done with TicketSQL, and the reading side covers ticket details and history. All five tools are supplied by RT (Request Tracker), the MCP server in the Claude marketplace that reaches a live RT instance via the REST2 API.